**Combining team and personal CLAUDE.md exclusions in Claude Code**

A team can agree on a baseline of CLAUDE.md files that Claude Code should skip, and each developer can add personal entries on top. This works because the exclusion arrays merge across the user, project, local, and managed settings scopes. No pattern at any of those scopes skips an organization-deployed managed CLAUDE.md file, even when it matches that file. The setting with this behavior is `claudeMdExcludes`.